A platform lead at a publishing house watches her new filter receive Claude prompts and return rejections all morning, yet no editor has been stopped and every manuscript upload goes through. She suspects a bug in her code.

Before debugging, she should check for shadow mode. Her filter is the organization's Inference hooks endpoint, which receives prompts and returns verdicts. In shadow mode, prompts and files or their details are still sent to the endpoint, but no verdict blocks a request or an upload, which matches her symptom.

The Compliance API activity feed shows whether it is on:

```
GET /v1/compliance/activities?activity_types[]=inference_hooks_config_updated
```

The `shadow_mode` field records whether Inference hooks run in shadow mode after each change. Null means that update did not change it, so she finds the most recent activity holding true or false.